**Troubleshooting: `results_url` is `None` on a message batch**

**Applies to:** the Message Batches API for Claude, called through `client.beta.messages.batches` in the Anthropic Python SDK. The values quoted come from the example output of the Claude Cookbook's batch processing tutorial (October 8, 2024).

**Symptom.** You submitted a batch (a group of Messages requests processed asynchronously), printed it, and found `results_url=None` and `ended_at=None`.

**Likely cause.** The batch is still running. In the example, a new batch began with `processing_status` set to `in_progress`, and both fields stayed `None` throughout that state.

**Check.** Fetch the batch again and look at its status and counts:

```python
batch = client.beta.messages.batches.retrieve(batch_id)
print(batch)
```

The printed `BetaMessageBatch` lists `id`, `cancel_initiated_at`, `created_at`, `ended_at`, `expires_at`, `processing_status`, `request_counts`, `results_url` and `type` (which reads `message_batch`). Within it, `request_counts` tallies requests by state. The unfinished four-request example showed:

```
RequestCounts(canceled=0, errored=0, expired=0, processing=4, succeeded=0)
```

All four requests were counted under `processing`.

**Fix.** Wait, then retrieve again. When processing finished in the example, the status changed to `ended`, `ended_at` received a timestamp, and `results_url` took the pattern `https://api.anthropic.com/v1/messages/batches/{batch_id}/results`. The counts had moved as well:

```
RequestCounts(canceled=0, errored=0, expired=0, processing=0, succeeded=4)
```

**After the fix.** Read all five counts once the status is `ended`. Besides `succeeded` and `processing`, the object reports how many requests are `errored`, `canceled` or `expired`, and those numbers show whether any request finished without succeeding.